**Model blocking in Claude Code for Team, Enterprise and API accounts**

Team, Enterprise and API are the three account types that Anthropic lists on its changelog announcement about blocking specific models in Claude Code. The intended readers are IT staff and admins. What the announcement gives them is a way to block a model even where their list of available models permits it, through the managed setting called `deniedModels`.